An administrator at a logistics company gets a message from a teammate: "Am I actually set up in the routing project's Workspace?" She already has the teammate's user ID and the Workspace ID, and she wants the record for that one person.

The Claude API has an endpoint for this in its organization section, called Get Workspace Member. It retrieves a single user's membership record in a specific Workspace. She supplies both IDs in the URL path:

```
GET /v1/organizations/workspaces/{workspace_id}/members/{user_id}
```

A successful call returns a `WorkspaceMember` object. In the documented 200 example, that object names the user, the Workspace and the role that the user holds there, so she can tell her teammate what the membership record shows.